A 12-point jump in exam scores produced the best first-exam results an instructor had seen in 15+ years of teaching his course, according to Anthropic's case study on Syracuse University. The gain followed a switch to flash-card-style practice, in which students type an answer for a given term and Claude grades it, noting where it could be stronger based on language actually used in class. The instructor, Chief Digital Officer Jeff Rubin, credited the design rather than the software, saying it "wasn't the tool" but "how I was using it."